Since `rendering/docx.md` already describes the renderer's behavior in full, reading the renderer's code is ruled out on the Word path. Claude is instructed not to open any file in `scripts/` and not to view one with cat, head or grep. The prohibition applies to every renderer script in that directory and comes from `k12-lesson-plan-creation`, the skill in anthropics/k12-teacher-skills that delivers lesson plans as editable Word documents on this path.